A setup failure during replacement of a setup-created certificate authority (CA) on a Claude Enterprise MCP tunnel must be corrected, and setup run again, before you move on. Continuing anyway conceals the failure. The proxy keeps serving its current certificate until that certificate expires, and the daily renewal stays silent about the problem until 30 days before the expiry date.